Four values get a browserless device started with Zoom authorization: `device_code`, which the device later uses for polling; `user_code`, which it shows to the user; `verification_uri`, the address the user visits; and `interval`, the number of seconds between polls. According to the Zoom plugin's OAuth flows guide, the Zoom OAuth server returns them when the device opens the Device Authorization Flow by sending its client ID to `/oauth/devicecode`.

```
POST /oauth/devicecode
client_id={CLIENT_ID}

{ device_code, user_code, verification_uri, interval }
```